**Letting a desktop agent log in**

Working inside an application that sits behind a login makes bad outcomes from prompt injection more likely for a desktop agent. A developer using Claude's computer use tool on the Claude API should read the guidance on jailbreak and prompt injection mitigation before giving the model account details. When logging in is needed, the username and password are supplied in the prompt itself, wrapped in XML tags. One example of a tag name for this purpose is `<robot_credentials>`.